During agentic work, Claude Fable 5.2 may say little to the user between tool calls. A long run of calls can pass with only a small amount of user-facing text. The start of a turn can be quiet too, since the model might issue its first tool call without stating what it's about to do. Neither behavior requires a code change to appear, so check both when you bring existing prompts to Claude Fable 5.2.